A sales team that wants to know which of this quarter's renewing customers might churn can have Claude Cowork grade the whole list. Product usage, customer sentiment, and unresolved commitments from executives feed each account's score, and no renewing account is left out. This workflow is called a renewal risk audit, and it appears on Claude Academy as a Sales use case that takes about 15 minutes.